**Which event name goes on the endpoint registration?**

*New to Claude Managed Agents. I want my self-hosted sandbox worker woken by an HTTP call, and I can't tell which event to listen for or where the endpoint is defined.*

Listen for `session.status_run_started`. You define the endpoint in the Claude Console's webhook settings, at https://platform.claude.com/settings/webhooks?workspace=default, and have it listen for that event. A handler behind the endpoint wakes when the event fires and begins polling the work queue.

Two conditions apply. Anthropic has to be able to reach the endpoint, which an always-on worker avoids because it makes only outbound HTTPS requests. The webhook-triggered pattern also needs an SDK worker in Python, TypeScript, or Go, since the `ant` CLI doesn't support it. Prebuilt self-hosted workers are in beta on the Claude API and Claude Platform on AWS.